**Where do a tool's description and parameters go in Java, and how does the tool reach Claude's runner?**

They go on a class. For the beta tool runner in Anthropic's Java SDK, which runs tools when Claude calls them, annotate the class with `@JsonClassDescription` and each field with `@JsonPropertyDescription`. Pair the class with a function through `BetaRunnableTool.of`:

```java
@JsonClassDescription("Search documents for relevant information")
static class SearchDocuments {
    @JsonPropertyDescription("Search query")
    public String query;
}

BetaRunnableTool searchDocuments = BetaRunnableTool.of(SearchDocuments.class, input ->
    BetaToolResultBlockParam.Content.ofBlocks(List.of(
        BetaToolResultBlockParam.Content.Block.ofText(
            BetaTextBlockParam.builder().text("...").build()))));
```

Register it with `.addTool(...)` in the `MessageCreateParams` that you give to `toolRunner`, then loop over the `BetaToolRunner`, which yields `BetaMessage` objects:

```java
AnthropicClient client = AnthropicOkHttpClient.fromEnv();

BetaToolRunner runner = client.beta().messages()
    .toolRunner(MessageCreateParams.builder()
        .model(Model.CLAUDE_OPUS_5_6)
        .maxTokens(1024)
        .addUserMessage("Search for information about the climate of San Francisco")
        .addTool(searchDocuments)
        .build());

for (BetaMessage message : runner) {
    IO.println(message);
}
```